Deciding whether a user or Anthropic created, updated or deleted a memory cannot rest on a missing client address. The Claude Compliance API Activity Feed has a value for the case where no address was captured, and that value leaves the question of who acted open. The rule covers `platform_memory_deleted`, `platform_memory_updated`, `platform_memory_created` and `platform_memory_store_created`. On those activities, the value is an `ip_address` of `0.0.0.0`.